`service_account_id` is an optional field in the Workload Identity Federation token exchange request (`POST /v1/oauth/token`) on Claude Platform, and `ANTHROPIC_SERVICE_ACCOUNT_ID` is the matching optional environment variable read by the Anthropic SDK. Neither one chooses the account. The federation rule named in the exchange decides which service account the minted token acts as. A developer who supplies the field or the variable must give the `svac_...` ID of that rule's target service account.

```bash
export ANTHROPIC_SERVICE_ACCOUNT_ID="svac_..."
```